**Data retention error: two possible causes**

The data retention error is what a request to a Covered Model (a Claude model that requires data retention) returns from a Legacy zero data retention (Legacy ZDR) workspace when the data retention exemption doesn't cover it. It has two explanations that look alike: the organization has no exemption, or the exemption exists but doesn't support the requested model. The error alone therefore can't show that an exemption from the Enterprise Frontier Safeguards (beta) application is missing. A valid check uses a supported Covered Model and comes from an internal use organization.